**Four tools for writing action templates**

Write, Edit, Read and Glob are the four tools named as allowed for the skill that produces one-click email actions in Anthropic's Email Agent Demo. No other tool appears in the list. The declaration is a single line of metadata at the head of the skill's SKILL.md file:

```
allowed-tools: Write, Edit, Read, Glob
```

That line belongs to the frontmatter of `action-creator`, found in the claude-agent-sdk-demos repository on GitHub.